**A clean upload is not a review**

Samuel, a tenant administrator for a regional planning commission, is short on time. A vendor's package with five skills inside went through the upload preview without errors, and he assumes the instructions in those skills have been vetted.

They have not. For a plugin package in Claude for Government, the upload on the **Plugins** card checks packaging, not skill content. Passing it shows that the package meets the archive rules, and it says nothing about what each skill tells Claude to do. Administrators should read each skill before adding it, whether it arrives on its own or inside a plugin, and they are responsible for the plugins they distribute to members. Before clicking **Add plugin**, Samuel unzips the package, opens each folder under `skills/`, and reads its `SKILL.md` and the reference files beside it.